Rafael writes software for a property management firm. Tenants send photos of leaks, leases arrive as PDFs, and staff want answers that point back to the clause they came from. So far he has worked only with plain text prompts and does not know where to learn the rest. The Claude Academy course "Claude on Google Cloud" covers advanced Claude features, including vision capabilities, PDF processing, citation generation and prompt caching. Vision is the topic to study for the photos, PDF processing for the leases, and citation generation for answers tied to their sources. To take the course, Rafael needs Python proficiency, basic JSON knowledge, a Google Cloud account with Agent Platform access and a Claude API key.